**Self-hosted runner orchestrator metrics added in Claude Code 2.1.328**

`claude_code_self_hosted_orchestrator_session_queue_wait_by_reason_seconds` is a metric that Claude Code 2.1.328 added to the self-hosted runner orchestrator's `/metrics`, so that a re-opened session's wait can be told from a new one's. `claude_code_self_hosted_orchestrator_sessions_given_up_total` is a second orchestrator metric from the same release. It counts, by cause, how often Anthropic gave up starting a runner for a session.